An on-call engineer at a moving company needs a go or no-go signal before upgrading the crew-dispatch server's link to Claude.

For an MCP tunnel in Claude Enterprise, this script for cosign 3 or later gives one. It loops over the Helm chart and both images, prints `Verified` with the reference for each that passes the signature and provenance checks, and exits at the first failure.

```bash
(
  set -- \
    --certificate-identity-regexp '^https://github\.com/anthropics/(mcp-gateway|tunnel)/\.github/workflows/publish\.yml@refs/heads/main$' \
    --certificate-oidc-issuer https://token.actions.githubusercontent.com
  for REF in \
    us-docker.pkg.dev/anthropic-public-registry/charts/tunnel@<chart-digest> \
    us-docker.pkg.dev/anthropic-public-registry/images/tunnel-gateway@<gateway-digest> \
    us-docker.pkg.dev/anthropic-public-registry/images/tunnel-client@<client-digest>
  do
    cosign verify "$@" "$REF" > /dev/null &&
      cosign verify-attestation --type slsaprovenance1 "$@" "$REF" > /dev/null &&
      echo "Verified $REF" || exit 1
  done
)
```

The digests come from the MCP tunnel releases page. Three `Verified` lines mean he deploys by those digests, copying the release to a private registry if the company uses one. With fewer than three, he must not deploy the release.